**The `action` body parameter of Create Action URL**

`action` is the single body parameter of the Create Action URL endpoint in the Claude API's beta user profiles API. Its type is `BetaUserProfileAction`, and it specifies the action taken by the person who opens the URL that the endpoint returns. A request body that sets it looks like this:

```json
{
  "action": {
    "type": "enroll_end_user"
  }
}
```